**Making Claude for Desktop launch a .NET weather server (macOS/Linux)**

To have Claude for Desktop on macOS or Linux start the C# weather server of the Model Context Protocol (MCP) tutorial, the user gives it the `dotnet` command along with `run`, `--project`, the absolute path of the project, and `--no-build`. These values go in a server definition named `weather`, nested under `mcpServers` in the app's configuration file `claude_desktop_config.json`:

```json
{"mcpServers": {"weather": {"command": "dotnet", "args": ["run", "--project", "/ABSOLUTE/PATH/TO/PROJECT", "--no-build"]}}}
```